Claude Code Desktop responds to requests about seeing an iOS app by having Claude start a simulator before it begins the work. A question such as "does the new screen look right?" is that kind of request. The app then shows in the iOS Simulator pane, a public beta feature on macOS that streams the simulated screen. After Claude fixes a bug or changes a screen, ask it to verify the change.